Shoppers assembling flat-pack furniture chat with a helper step by step, often for thirty turns. The developer wants one number per request that shows how much new material the app paid extra to store for later reuse, and a sense of what size is normal.

On the Claude API that number is `usage.cache_creation_input_tokens`. It counts the tokens that the current request wrote to the prompt cache, and those tokens are billed at the write premium of about 1.25×.

In a steady multi-turn loop the value should be small relative to the conversation: roughly the previous assistant output plus the newly appended input. At turn thirty, that means about one assistant reply and one shopper message. A value near the full conversation size on every request means that the whole history is being written again each time and needs investigating.